A customer-support inbox sends requests to `/v1/chat/completions` with each customer's access token so that customers pay for their own Claude usage. Its logger reads `x-request-id` for every failure, yet the entries for rejected tokens have a blank ID and an unexpected body.

Linked billing, a Claude Platform OAuth feature in beta, treats this error differently. A `401` for an access token has the `/v1/messages` error form and the `request-id` header on both endpoints, `/v1/messages` and `/v1/chat/completions`. Other refusals on `/v1/chat/completions` use `x-request-id` and put the error type in `error.code`.

For an access-token `401`, the inbox should read `request-id` and parse the body as a `/v1/messages` error, with a top-level `"type": "error"` and the error type in `error.type`. The linked billing `401` has no error code, so there is no `error.details.error_code` to read.